**Decision guide: wording limits in the Coverage section of a Claude Security report**

The report spec of the Claude Security plugin for Claude Code restricts how CLAUDE-SECURITY-RESULTS.md may describe gaps in a scan. Researchers are the agents that read code for flaws, and the panel is the set of verifiers that votes on their candidates.

**Is coverage.prunedBuckets non-empty?**
Write each group's name whole and state that none of its researchers was asked about memory-safety bugs, which is what the ":memory-and-unsafe" suffix records. Give only the workflow's reason: judging from language alone, before the researchers were briefed, it took the code to be all in managed languages. Do not add that the lens does not apply to such code, and do not present the prune as something the researchers or the panel did.

**Is coverage.researchersReturned below coverage.researchersDispatched?**
State how many researchers did not return. With 10 or fewer entries in coverage.lostResearchers, name each and quote its reason. With more than 10, group them by reason. Explain an absence only by its recorded reason, and credit nothing outside coverage.returnedReadings when saying what was read.

**Was this a changes or commit scan?**
Say that the change, not the repository, was reviewed, and that a flaw the change plays no part in is left to a scan of the codebase. Present coverage.researchEffort as the effort requested rather than measured, since the model's runtime may apply its own.

**Does coverage.preExisting have entries?**
List every one as a candidate the panel judged real but predating the change.